**Decision guide: query Raindrop directly or hand off to Raindrop Triage**

Raindrop's MCP server connects a coding assistant to Raindrop through named tools, and Raindrop presents two routes for looking into a problem. The choice depends on who should do the investigating.

**When the developer wants to inspect the data.** The server supports querying directly from the coding assistant. The data that can be queried covers events, signals, issues, conversations, and memory in Raindrop.

**When the developer wants to delegate.** The investigation can be handed to Raindrop Triage. Raindrop describes Triage as its expert investigator for AI applications, and says the handoff takes a user from "something looks off" to a code fix without leaving the editor.

**When the work concerns signals.** Signals are one of the five queryable kinds of data, and several listed tools relate to them. `create_signal` and `create_rql_signal` are the two creation tools. `auto_tune_code_signal` and `apply_auto_tune_run` are the two with auto-tuning in their names. Raindrop's server offers `count_matches` and `dismiss_stumble` as well.

**When the work concerns an agent.** Three tool names mention an agent. `ask_agent_question` names a question, `get_agent_conversation` names a conversation, and `get_agent_progress` names progress.

Both routes, direct querying and the handoff to Raindrop Triage, start in the coding assistant and run through the same MCP server.